Seeing a list of skills on Claude Platform takes a `GET` request to the top-level path of the Skills API, which manages skills and skill versions. Nothing follows `skills` in the path, since the request does not target one particular skill:

```
GET /v1/skills
```

The operation is called List Skills. Its counterpart for versions, List Versions, is a different endpoint that needs a skill ID in the path.